An appliance repair company has long service manuals and a library of photos and how-to videos. Its developer is building a helper on Claude for technicians. Sometimes it must find a single passage in a manual, sometimes the whole manual, and sometimes a picture or clip of a part.

Finding material by meaning takes embeddings, which are numerical vectors that can be compared for similarity. Since Anthropic does not supply an embedding model, the developer can turn to a provider such as Voyage AI by MongoDB, which has a model for each of these needs.

For the manuals, `voyage-context-4` is the one to use: it is meant for chunk-level retrieval (individual pieces of a document) and document-level retrieval. For the media library, `voyage-multimodal-3.5` fits, because it embeds text, images, and video.